**Q: So the old QuickBooks connector in Claude shuts off on December 22, 2026?**

No, that date marks a different event. According to the Claude changelog of December 7, 2026, the older Intuit QuickBooks connector leaves Claude Marketplace on December 22, 2026, and it stops working later, in January 2027. The changelog gives only the month for the shutdown, without a specific day. Its replacement is the new Intuit QuickBooks plugin, which you add from Plugins in Claude and connect to your Intuit account.